**Q: I'm short on time. What happens if I tell the policy-starter skill to skip the questions and "just draft a full policy"?**

Expect pushback. The policy-starter skill in Anthropic's ai-governance-legal plugin calls drafting without scope "the failure mode" and gives Claude this reply: "A policy that tries to cover everything covers nothing. Which sections do you want? Here's the checklist." One round of negotiation is fine under the skill, and so are two. Once you choose, the limit also runs the other way: Claude is told not to generate sections you didn't ask for. If you picked 1, 2, 3, 4, 5 and 9, it should not add section 6 (training and certification) on the grounds that "a real policy needs training."